**Why a tool loop must not trim Claude's earlier turns**

When sending tool results back to Claude Sonnet 5.5 with thinking enabled, do not keep only the text and tool calls from the previous assistant turn. The whole turn has to go back exactly as it arrived, on each follow-up request:

```python
# Anthropic Python SDK
full_conversation.append({"role": "assistant", "content": response.content})
full_conversation.append({"role": "user", "content": tool_results})
```

In this code `tool_results` is the list of `tool_result` blocks for that turn. The rule covers `redacted_thinking` blocks as well as `thinking` blocks. Its cause is that thinking blocks are signed and tied to the conversation that came before them.